`user.interrupt` has no effect on a Claude Managed Agents session that is paused at its session budget, meaning all of its threads are paused at the spend cap. The API accepts the event and then ignores it. It never shows up in the session's event list and nothing about the session changes. Raising or removing the budget is what lets the work continue.